**The `path` field of `SdkPluginConfig` (TypeScript Agent SDK)**

`path` is the string in an `SdkPluginConfig` that gives the location of the plugin directory. A relative path resolves against the `cwd` option when the session starts. The rule is stricter later on: the path must be absolute when the plugin is loaded mid-session with `addPlugins`.

```typescript
plugins: [
  { type: "local", path: "./my-plugin" },              // resolved against cwd at session start
  { type: "local", path: "/absolute/path/to/plugin" }  // the form addPlugins requires
];
```